**Q: We're scripting some desk phone upkeep in Zoom Phone: reboots, syncs, and swapping a device's provision template. I figured `phone:update:device` would be the scope for all three. Right?**

No, that scope is listed for the Update a device endpoint, and your three operations each have their own. According to the granular OAuth scopes reference in the Zoom plugin from Anthropic's knowledge-work-plugins repository, rebooting a desk phone uses `phone:write:reboot_device`, syncing deskphones uses `phone:write:sync_device`, and updating a device's provision template uses `phone:update:device_provision_template`. Each carries an `:admin` or `:master` suffix, for example `phone:write:reboot_device:admin` or `phone:write:sync_device:master`. Reboot and sync are write actions, while the provision template change is an update action.